The agent in Claude Desktop on 3P, meaning the Claude Code engine behind each session, uses one proxy: the one resolved for your inference endpoint. Inference, the agent's remote MCP connections, and in Code sessions its web fetches and plugin installs all go through it. Per-host rules in a PAC (proxy auto-configuration) script are not re-evaluated inside the agent. For a local Code session, the app does ask the script about GitHub's hosts, and it adds to `NO_PROXY` GitHub hosts that the script sends direct, by the rule defined for `egressProxyPacUrl`.